If a Claude executor model handles nearly every task without calling the stronger model it was paired with, first check whether its effort was recently reduced, and put the effort back if consultations fell off afterward. You can also request consultations in the system prompt and then remeasure, because results vary. Claude Sonnet 5.5 showed no clear change from the suggested prompt across 20 SWE-bench Pro problems. Both steps target the consult rate of the advisor tool, a beta feature.